An epidemiologist has a question that needs a tidy spreadsheet, a pile of messy field notes and a huge export from another group. Merging them by hand would take so long that the question has sat untouched for a year.

AI Fluency for Scientists, the beta Claude Academy course, points to this kind of problem as one where AI can change the work. AI can reconcile different kinds of data, cope with very large amounts, and work with material that is unorganized, unclean or qualitative. Many research questions span data stored in separate places, and because manual joining is possible but slow, they often stay unanswered. Lesson 34 has learners practice by giving Claude two very different open datasets and asking it to bring them together.